**Q: Curious about ordering. When I send Claude both a system prompt and a conversation on Amazon Bedrock, which one does it take in first? I want the role in place for the user's very first question.**

The system prompt comes first. With Claude on Amazon Bedrock, the system prompt, which you pass in the top-level `system` parameter of the `converse` call, is processed before any user messages in the conversation. Claude therefore knows which role to adopt before it sees user input.

Suppose the system prompt says "You are an AWS cloud support specialist" and the opening user message asks how to host a Postgres database. Claude already has the specialist role when it reaches that question, so the role doesn't need to be stated in the user message.